**Pointing Claude at a repository in Claude Tag: shorthand or URL**

Someone used to GitHub in Claude Tag may type `owner/repo` and see the repository attach itself to the thread automatically. That behavior is part of how GitHub works there. For a project hosted on GitLab, the user pastes the complete project URL into the message, and Claude then reads it by API through the GitLab connector.